**Q: My guess is that the pptx-author skill has Claude write some Python and run it to get a deck, rather than calling a dedicated slide tool. Is that right?**

Yes. In Anthropic's financial-services repository, the pptx-author skill tells Claude to write a short Python script and run it with Bash. The library it names is `python-pptx`, and its example script begins with these imports:

```python
from pptx import Presentation
from pptx.util import Inches, Pt
```

The script builds the slides and saves the result as a .pptx file under `./out/`. This approach suits the skill's purpose, which is producing a deck in headless managed-agent sessions where no Office app is open.